OpenTelemetry support is built into the Anthropic PHP SDK and depends on one step in your application: registering an OpenTelemetry tracer provider. After that, the SDK emits a span, a trace record of one operation, for each request it sends. Those spans can then be sent to your observability platform.